**We run Claude Models on Google Cloud (Google managed). How do I set encryption keys or buckets, for the project and for a single user profile?**

Two `data_controls` requests do this, and both are sensitive actions in a Claude Console organization, so send them with an access token. They differ in path and scope.

```
POST /v1/organizations/providers/google/projects/{project_number}/data_controls
POST /v1/user_profiles/{user_profile_id}/providers/google/data_controls
```

The project request needs a token with the `org:admin` scope. The user profile request sits outside `/v1/organizations`, so don't prepend that prefix, and its token needs `user:developer` or `workspace:developer` instead of `org:admin`. A Console Admin API key can't send either one, even when an admin has allowed API keys to perform sensitive actions.